**Does building an in-meeting app with the Zoom plugin always require its REST API skill?**

It doesn't. The partner-built Zoom plugin in anthropics/knowledge-work-plugins gives a skill chain, the sequence of plugin skills for this job, and marks the last link as optional:

```
zoom-apps-sdk  -->  oauth  -->  zoom-rest-api (optional)
```

The chain begins with `zoom-apps-sdk`, which the in-meeting apps guide calls the primary skill. Next comes `oauth`, which covers authentication. The third skill, `zoom-rest-api`, is for server-side API calls, and it is the only one of the three that the guide labels optional.